`BetaManagedAgentsAgentToolConfigParamsUnion` is the Go SDK type for one `configs` entry, a per-tool override in the Claude Managed Agents toolset `agent_toolset_20260401`. You fill in the arm that matches the tool, as in this `web_fetch` entry, where `...` stands for the settings:

```go
BetaManagedAgentsAgentToolConfigParamsUnion{OfWebFetch: &anthropic.BetaManagedAgentsWebFetchToolConfigParams{...}}
```

The union has eight arms: `OfBash`, `OfRead`, `OfWrite`, `OfEdit`, `OfGlob`, `OfGrep`, `OfWebFetch` and `OfWebSearch`.